**Q: Total beginner here. I ran `pip install anthropic` and it worked. What do I write first so my script can talk to Claude?**

Start by creating a client, the object through which your script makes its Claude API calls. In the Anthropic SDK for Python, you import the `Anthropic` class from the `anthropic` package and instantiate it:

```python
import os
from anthropic import Anthropic

client = Anthropic(
    api_key=os.environ.get("ANTHROPIC_API_KEY"),
)
```

Mind the capitalization: the package is lowercase `anthropic`, and the class is `Anthropic` with a capital A. The `api_key` line reads your key from the `ANTHROPIC_API_KEY` environment variable. That is also the client's default, so you may leave the argument out. With the client in hand, you send a message by calling `client.messages.create()`.